**Q: Hi! First time setting buckets for Claude Models on Google Cloud (Google managed). Does the Console setting that allows API keys for sensitive actions let our Console Admin API key do it?**

It doesn't. Buckets and encryption keys are set through the `data_controls` requests, and a Console Admin API key can't send them even with **Allow API keys to perform sensitive actions** on, as it doesn't belong to a user or service account. There are two such requests:

```
POST /v1/organizations/providers/google/projects/{project_number}/data_controls
POST /v1/user_profiles/{user_profile_id}/providers/google/data_controls
```

Use an access token: `org:admin` scope for the first, and `user:developer` or `workspace:developer` for the second, which covers one user profile. For a key-only tool, use a personal key or service account key scoped to the organization.